**`text` blocks in app tool results**

A `text` block in a result's `content` is what Claude reads when an app tool in an MCP App's view returns, so put the information Claude needs there. Claude reads `structuredContent`, as JSON, only when `content` gives it no text at all. A block of another type, such as an image, also produces text for Claude, which means `structuredContent` goes unread in that case. A TypeScript handler returns text like this:

```ts
return { content: [{ type: "text", text: "Added " + name + "." }] };
```